**How to set up Claude Code in your terminal**

This guide gets Claude Code, Anthropic's command-line coding assistant, running on your machine. When you finish, Claude will be ready in your terminal to help with coding projects and tasks.

**Before you begin**

Check that your operating system is one of the three that Claude Code works on:

- macOS
- Linux
- Windows, either natively or inside WSL (Windows Subsystem for Linux)

Windows users can take either route, so WSL is an option and not a requirement. The second step asks for a login to your Anthropic account, so have those details at hand.

**Step 1: Install**

Open the Claude Code quickstart and follow its Step 1, which covers installation.

**Step 2: Start and log in**

Run this command in your terminal:

```
claude
```

On this first run, Claude Code prompts you to log in to your Anthropic account. Starting the program and logging in count as a single step, because the same command leads to both.

**After setup**

Those two steps are the whole process: install, then run `claude` and log in. From there Claude Code works directly in the command line, where you can bring it any coding task you are working on. If you need more detailed instructions, the full setup guide is at docs.anthropic.com.